**`cursor.execute(sql_query)` runs what Claude wrote**

`cursor.execute(sql_query).fetchall()` is the line in the Claude Cookbook SQL notebook that actually queries the database. Claude (`claude-opus-5-5`) supplies only the text stored in `sql_query`; the Python application, using a `sqlite3` cursor, executes it, prints every returned row, and calls `conn.close()` on the connection once the work is finished.

```python
results = cursor.execute(sql_query).fetchall()
for row in results:
    print(row)

conn.close()
```